Fast mode traded a higher price for quicker output on Claude Fable 5.2 and Claude Mythos 5.2. Anthropic launched it for both models on November 9, 2026, for Messages API requests. Output could be up to 2.5x faster, and it was billed at premium pricing. The listed platforms were the Claude API, Claude Models on Google Cloud (Anthropic managed), Claude Models on Google Cloud (Google managed), and Microsoft Foundry as a separate deployment.